**Three checkpoints for a failed Claude Enterprise MCP tunnel request**

Connection, handshake, routing: these are the checkpoints of a Claude Enterprise MCP tunnel request, listed in the order you examine them. The connection runs from the tunnel client (`tunnel-client`) to Anthropic. The handshake is the TLS negotiation between Anthropic and the proxy (`mcp-proxy`). Routing is the proxy passing the request on to your MCP server. Read the last 15 minutes of both logs, then work down the list from the top. Research preview tunnels can use this procedure only on release 3.0.0 or later.